Repeated verification prompts from Microsoft, or being returned to the sign-in step, can interrupt setup of Claude's Microsoft 365 connector. The person to contact is your Microsoft Entra administrator, because the cause may be a Conditional Access policy that is blocking the connection. Point the administrator to the Claude help center, where the relevant entry is titled "Conditional Access is blocking the connection".